Go programs on macOS verify TLS certificates through the Security framework, and for that they must reach `com.apple.trustd.agent`. One situation that calls for it inside Anthropic Sandbox Runtime (srt) is `httpProxyPort` combined with a MITM proxy and a custom certificate authority. Restoring the access has a price, since the trustd service becomes a potential path for data exfiltration. The srt option that restores it, `enableWeakerNetworkIsolation`, should therefore stay off unless Go TLS verification is required.